Reviewing everything that has happened in a Claude Managed Agents session, including events from before the client connected, takes something other than the real-time stream. A Server-Sent Events connection starts with whatever occurs after it is established and never looks backward. The complete history comes from a paginated listing instead, exposed in the Python SDK as `client.beta.sessions.events.list(session_id=session_id)` and over HTTP as `GET /v1/sessions/{id}/events`.